**Estimating engineering effort: how much more do we own with our own Claude API tools versus Anthropic's server tools?**

With a user-defined client tool, two jobs are yours. One is execution: when a response has a `tool_use` block, your code performs the operation. The other is the agentic loop: you send the output back as a `tool_result` block and repeat while `stop_reason` is `"tool_use"`.

Server-executed tools such as `web_search`, `web_fetch` and `code_execution` move execution to Anthropic. You enable the tool and read results instead of producing them, and you never build a `tool_result` for those tools. Budget a little work for the two main exceptions: a loop that pauses with `pause_turn`, and a turn that also calls one of your client tools.